`/math-proof:siege`, a skill in the math-proof plugin for Claude Code, runs rounds in which a judge sends questions to workers and keeps a ledger of claims marked PROVED, REFUTED or OPEN. Before round MIN_ROUNDS the judge may conclude only under one condition with two parts. The ledger must hold the headline goal settled, as a PROVED or REFUTED line tagged [GOAL], and it must also hold at least two PROVED lines tagged [AUDIT]. A proved goal line is written in this form:

```
PROVED: [GOAL] …
```